**My `user.message` was accepted a moment before the session hit its spending cap, and the agent never read it. Is it lost? Should I resend?**

It is waiting, and resending won't work. In Claude Managed Agents (beta) with async tools, a message that the API accepted just ahead of the cap sits unread at least until you raise the budget or remove it. Any message you send to the primary thread once the budget stop is in effect gets a 400 error. Meanwhile, new calls from open scripts fail, and the server ends some of those scripts itself. Change the budget first. Raising or removing it is the earliest point at which the waiting message can be read.